A laundromat chain has sold its old dryers, and the troubleshooting note about them should go. The developer wants it removed only if the text is still what she read a minute ago, and she wants the removal to show in the history.

Both come with memory stores on Claude Managed Agents (public beta). A memory is one text file in a store, and the Python SDK removes it with `client.beta.memory_stores.memories.delete(mem.id, memory_store_id=store.id)`. Like any other mutation, the delete records a memory version, an immutable snapshot, here with `operation` set to `"deleted"`. Adding `expected_content_sha256` makes the delete conditional on the content hash:

```python
mem = client.beta.memory_stores.memories.retrieve(memory_id, memory_store_id=store.id)

client.beta.memory_stores.memories.delete(
    mem.id,
    memory_store_id=store.id,
    expected_content_sha256=mem.content_sha256,
)
```

This parameter differs from the one on `memories.update`, which takes a `precondition` of type `content_sha256`.